A developer at an online shop noticed that the chat assistant on the site could explain the refund policy but still handed every refund to a person. She wanted to know whether support software was heading toward doing the job itself. Anthropic's customer case study on Intercom, a customer service platform, speaks to that question. It describes Intercom's next frontier for Fin, its Claude-powered AI agent, as enabling Fin to handle complex tasks autonomously, with processing refunds and managing account changes as the examples. The reason given is resolution rate. Fin averaged 51% resolution out of the box, and Pedro Tabacof, Staff Machine Learning Scientist at Intercom, said the capability to handle complex workflows autonomously "will take us from 50% average resolution rates to potentially 80 or 90%." That figure was his projection, not a measured result.